Trading placement for reasoning is possible when a file that others can edit already sits in a live Claude conversation's opening message or `system`. Leave both untouched, and the thinking produced since their last change is kept, at the cost of the old text still reading as an instruction. Where they changed earlier, add `"drop_block"` (the `prefix_mismatch_behavior` value that drops invalid thinking; `adaptive` thinking required). Secrets, injected text and personal data that must be deleted cannot stay and are removed instead. Later versions of the file arrive as appended `tool_use` / `tool_result` pairs.